**Q: Can my MCP server stop and ask the user for more input on any request it receives, or only on some?**

Only on three. In the 2026-07-28 version of the Model Context Protocol (MCP) specification, a server asks for more information through the Multi Round-Trip Requests (MRTR) pattern. It answers a client request with an `InputRequiredResult`, a result indicating that additional input is needed before the request can be completed. Servers MAY send that result in response to:

- `prompts/get`
- `resources/read`
- `tools/call`

On every other client request, servers MUST NOT send an `InputRequiredResult`. So a server can pause a tool call, a resource read or a prompt retrieval to request an elicitation, a sampling message or the roots list, but it can't do this for any request outside those three methods.